The lbo-model skill in the model-builder plugin of Anthropic's financial-services GitHub repository names circular reference errors and impossible negative balances among the common errors in LBO (Leveraged Buyout) models. A circular reference stops the model from calculating, and the skill's fix is to use beginning balances for interest-type calculations, which breaks the circle. Negative balances where none are possible come from paying or using more than is available, and the skill's fix is to use `MAX(0, ...)` or `MIN` functions appropriately.